A nonprofit fundraiser had her own Claude account before her employer added her to its Team plan under the same email address. She opens Claude and cannot tell which of the two she is in.

When an individual account and a Team or Enterprise plan account are tied to one email address, Claude lets her switch between them. She clicks her initials in the bottom left corner, selects the account she wants, and looks for the check mark, which indicates the active account.

Her colleague's situation differs: his personal and work accounts use different email addresses. He has to log out and then log in with the other address.